A school district's IT team keeps a database of staff Slack channels and saves each one's Claude Tag identifier. One morning a saved `slch_` value that worked last week returns `404`, although the channel still exists in Slack.

The Claude Tag API, a beta for Claude Enterprise organizations only, gives a set-up channel a `slch_` ID and a set-up workspace a `slws_` ID. Exactly two events change those IDs. The first is removal: the channel or workspace is removed and then set up again. The second is replacement: someone sets a channel up again in claude.ai while read-only mode is off, which can replace the channel's record. After either event, the old ID returns `404`.

The team should ask whether either event happened, then find the current ID by filtering List Slack Channels with Slack's own `slack_workspace_id` and `slack_channel_id`.